An integration test for Claude Managed Agents (beta) might create a session from a stored agent ID and an environment, run its checks, and then get rid of the session at teardown. The teardown step needs the session's ID, which the session object exposes as `id()`. In the Anthropic Java SDK, that ID goes to `client.beta().sessions().delete(...)`.

```java
// Teardown
client.beta().sessions().delete(session.id());
```